# How to Read a TRES Finance Ledger Reconciliation Export from the Top Down

Ledger Reconciliation (`RECONCILIATION_LEDGER`) has 7 tabs and 57 columns, and the playbook of the `tres-report-analyzer` skill in the TRES Finance plugin for Claude Code rates it the most complex report. The playbook tells Claude to start with the Summary tab and go deeper only where a check fails. Columns marked (T) are in tokens and those marked ($) are in fiat.

1. **Summary.** Read the 12 attribute rows and find Check, the key row. Zero on both the Running and Historical checks means the organization is fully reconciled. Report whether the check passes, along with the total Running Fiat and total Historical Fiat closing balances.
2. **Inventory Reconciliation.** An asset with a non-zero Check (T) or Check ($) has an inventory discrepancy. Give the pass and fail counts and the top 3 failing assets by absolute check amount.
3. **Running Token Reconciliation.** Count non-zero Check (T) entries. Each marks an asset for which Opening + Inflows - Outflows - Fees does not equal Closing. Report passing versus failing assets.
4. **Running Fiat Reconciliation.** A non-zero Check ($) shows that the fiat flow does not balance. Report pass and fail counts and the total fiat gap.
5. **Historical Token Reconciliation.** If Check Open (T) or Check Close (T) is non-zero, the on-chain balance differs from the book balance. State how many assets show open drift versus close drift, and the largest drift amounts.
6. **Historical Fiat Reconciliation.** Repeat step 5 in fiat terms.

The report's Roll Forward Reconciliation tab, and its raw_data tab if present, have their own checklists in the same playbook.